**`$.theme.set` replaces the whole theme**

In a Claude Code mod, `$.theme.set` sets the theme of the Desktop app's Code tab, and every call replaces the entire theme. After any mod in the session calls `$.theme.set` or `$.theme.clear()`, the colors, backdrop, message style, and sound from an earlier call are gone. Pass all parts of your theme in one call, as this JavaScript line does with colors and a message style (`style` needs Claude Code v2.1.329 or later):

```javascript
await $.theme.set({ colors: theme, style })
```

Run only one theme-setting mod at a time.